# Decision guide: delivering Claude Code managed settings and bounding versions

Once a Claude Code policy file is written, an admin still has to choose how it reaches machines and which builds may run.

## Admin console or MDM?

Settings sent from the admin console are a client-side control with known ways around them:

- On a device the organization doesn't manage, an engineer can get around them.
- They are bypassed when Claude Code is configured for a third-party provider such as Amazon Bedrock or Google Cloud's Agent Platform.
- Claude Code can apply its local cache of console settings at startup, so an engineer's edit to the cache can stay in force until the next successful fetch.

Choose MDM delivery to enrolled devices when you need stronger enforcement.

## Can both channels be used?

By default they do not combine. Claude Code checks the admin console first and uses only the first managed source that delivers a policy key. A single policy key in the console therefore causes the MDM copy to be ignored, without a warning, apart from the keys that are read from every source.

## A floor, or a floor and a ceiling?

```json
{ "requiredMinimumVersion": "2.1.309" }
```

With this key, Claude Code will not start on any version under the floor. That shuts out older builds, which may lack some managed settings or enforce them less completely. The key arrived in a build from early June 2026 and works only on that build and later ones.

| Goal | Setting |
|---|---|
| Exclude old builds | Set `requiredMinimumVersion` |
| Benefit from later fixes to enforcement gaps | Raise the floor as newer builds are approved |
| Keep engineers on versions the organization has assessed | Add `requiredMaximumVersion`, because newer versions still start under a floor alone |